Ingrid told her team of data engineers to set their own transcript retention period in Claude Code. She wants to know which machines actually did and which are quietly running on the built-in length.

Two attributes on Claude Code's `claude_code.retention_sweep` OpenTelemetry event (v2.1.227 or later) answer that. `period_days` is the retention period, in days, that the cleanup sweep started with. It comes from `cleanupPeriodDays` in the merged settings, after any change made by a `settings.read` hook, and it is `30` when the key ends up unset. On events where `result` is `"skipped"`, it shows the value the sweep would have used, based only on the settings sources Claude Code was able to read.

`used_default` is `"true"` when `period_days` fell back to `30` and `"false"` otherwise. Filtering complete events for `"true"` gives Ingrid the runs where the 30-day default applied.